A junior technical artist at a small animation studio inherits a project file from a colleague who has left. The setup inside is tangled, nobody wrote notes, and he keeps losing time hunting through reference pages to work out what each piece does.

Blender MCP, listed as the Blender plugin in the Claude marketplace on claude.com, addresses both problems. According to its listing, it "offers a natural language interface with Blender's Python API, improving access to documentation, and allowing users to explore and understand complex setups." The Python API is Blender's programming interface for Python code. The listing therefore claims two benefits that match his situation: documentation that is easier to reach, and a way to explore a complicated setup and understand it using plain language.

He can find it at claude.com/marketplace/plugins/blender. The listing states one condition: the MCP Server needs an add-on, covered at https://lab.blender.org/mcp-server/#addon.